A systems administrator lets Claude tidy up configuration in his home directory. He worries about a change landing in a file that his shell reads at startup, where one added line could run a command he never intended.

Claude Code 2.1.160 added a prompt for exactly these locations. It asks before writing to the shell startup files `.zshenv`, `.zlogin` and `.bash_login`, and before writing to `~/.config/git/`. The stated reason is that such writes could otherwise lead to unintended command execution. From version 2.1.160, if the cleanup involves writing to `.zlogin` or to something under `~/.config/git/`, he sees a prompt first and the write does not simply go through unannounced.